Nothing in a ski-resort guest bot's code deletes or rewrites a chat turn, but on Claude Haiku 5.5 its earlier reasoning keeps getting discarded mid-conversation.

The cause is indirect change. Preserved thinking, which Claude Haiku 5.5 has, requires the `system` prompt, the set of `tools` and the messages before each `thinking` block to match the record in the block's `signature`. Three ordinary mechanisms alter what was already sent to the Claude API:

- a system prompt re-rendered between requests, here with fresh snow depths
- a tool list that grows when a plugin connects, such as lift-ticket booking
- a lossy round trip through the app's own message types, which returns turns that differ from the originals

The developer should compare consecutive request bodies in those three parts, then keep the prompt and tool set fixed and resend earlier messages without loss.